If model text in a merchant agent's change preview gives a currency or weekday that conflicts with the change record, anthropics/commerce-agents removes that text; the hook responsible is `enrich_change_preview`. Merchant components in general draw their facts from six fields: `latest_snapshot`, `seen_series`, `seen_campaigns`, `seen_analyses`, `seen_listings`, and `seen_changes`, all on `MerchantSessionState`. Shopping components draw on the cart, an order read, or the products recorded in `ShoppingSessionState.seen_products`.